The engineers at a furniture retailer are eager to start coding an agent that answers order questions. Their product manager wonders whether anything needs to happen before the first line is written, and who else should be in the room.

Phase 1 of the agent implementation workflow in Anthropic's "Zero Trust for AI Agents" guide, titled "Identify requirements," covers this step. It asks a team to define three things: the regulatory requirements it needs to meet, the operational goals it is trying to accomplish, and the constraints it is working within. It also names four groups of stakeholders to align before building: security, legal, compliance and business.

For the product manager, that means writing down those three definitions and getting agreement from all four groups first. Supply chain risks and agent boundaries follow in Phases 2 and 3.